Chats, project files, and cloud Cowork sessions get different search treatment on Claude Enterprise with a customer-managed encryption key (CMEK). A chat or project file that is added or updated after the key takes effect, up to a day after you add it, is indexed under your key. Cowork sessions in the cloud are left out of indexing, cloud runs of scheduled tasks among them. For those sessions, search matches the title and nothing else.